**Q: I've drafted plenty of CIMs, and banks differ on this. Where does Anthropic's cim-builder skill put growth ideas and operating details?**

They get separate sections in the Confidential Information Memorandum (CIM) structure defined by the cim-builder skill, part of Anthropic's Investment Banking plugin.

Growth Opportunities, section IV, covers organic growth levers (new products, markets, pricing), M&A or add-on opportunities, operational improvements, technology investments and white space analysis.

Operations, section VI, covers organizational structure, key personnel, facilities and geographic footprint, technology and systems, and supply chain and vendor relationships.

Note the split: operational improvements and technology investments sit under Growth Opportunities, while technology and systems sit under Operations.